An engineer at an architecture firm is building a replay viewer for staff Cowork sessions. His mock-up has one panel for Claude's reasoning before each answer and another listing every tool that was available. When he loads real transcripts, both panels stay empty.

The transcripts come from the Compliance API, whose session endpoints serve Claude Enterprise content. No session transcript includes thinking blocks or tool definitions. That holds for local sessions, which run on users' machines, and for remote sessions, which run in the cloud.

The viewer can be built around what transcripts do carry: user prompts as `text` blocks, the assistant's text output, and tool calls with their results. A `tool_use` input shows what Claude passed to a tool, truncated to 10,000 bytes by default, even though the tool's definition is missing. He should drop the two panels and show those items instead.